A developer who wants Claude Code to edit files and run commands directly on their own computer, with full access to the files, tools, and environment already there, does not need to pick anything special. That arrangement is the Local execution environment, and it is what Claude Code uses by default among its four environments (Local, Cloud, SSH, and Remote Control).